**Before moving agent sandboxes to per-customer credentials, is there any linked customer that won't have one?**

Yes. In Claude Platform OAuth Linked billing, a Beta Service, the per-customer credential is an OAuth access token that can bill only that customer, and a customer who approved only the deprecated scope has no access token of their own. There is nothing to hand to a sandbox for that customer.

Check what each customer approved. A refresh token, which keeps the access token renewed, requires **Offline access** turned on for your app and the customer's approval of `billing:attribution offline_access`. Do this check before you turn off operator-only authentication too, because afterward only a customer's own access token can bill them.